Current instructions for pulling logs out of a Zoom SDK come from Zoom's own guides. Meeting SDK developers use https://developers.zoom.us/blog/msdk-log-retrieval-instructions/, and Video SDK developers use https://developers.zoom.us/blog/vsdk-log-retrieval-instructions/. When either link cannot be reached, a search for "zoom sdk log retrieval" is the fallback. Such logs serve two ends: diagnosing problems while building and supporting an escalation to Zoom support. This guidance opens "SDK Logs & Troubleshooting", part of the general skill in the Zoom plugin (`partner-built/zoom-plugin`) in Anthropic's knowledge-work-plugins repository on GitHub.